**Background job done. New ID for the final result?**

*My Claude async tool call already got a `"running"` result under its ID. The tests have now finished. Do I need a fresh ID, and something like `"status": "done"`?*

Reuse the original `tool_use_id`. The final result of a successful background call is a `tool_result` block with that ID and the output as `content`. Anthropic's Python example loop for the Messages API sets no `status` field on it:

```python
{
    "type": "tool_result",
    "tool_use_id": tool_use_id,
    "content": future.result(),
}
```

Here `future` is the finished `concurrent.futures` future, and its result is a string such as `"api: 227 passed, 1 failed (test_login)"`. That run counts as a successful call even with a failing test, since the tool returned normally. The example uses `"status": "failed"` for missing input or a raised exception.